# The Weekly Prep Brief Skill in the Common Room Plugin

The Common Room plugin is a partner-built plugin in the anthropics/knowledge-work-plugins GitHub repository. It connects Claude to Common Room's MCP server and supplies ten skills for common sales rep workflows. One of them, `weekly-prep-brief`, produces a comprehensive briefing that covers every external call a rep has in the next 7 days.

The skill's description lists the wording that triggers it: "weekly prep brief", "prepare my week", "what calls do I have this week" and "Monday prep". The list is open-ended, because the description also names any weekly planning request as a trigger.

Four steps make up the briefing process, and they run in this order:

1. **Get the week's external meetings.** An external meeting is one with attendees from outside the rep's organization.
2. **Confirm the meeting list.** The user reviews the list before research starts.
3. **Research each meeting.** The work covers the account and the external attendees.
4. **Synthesize the weekly brief.** The findings are compiled into a single document.

The main instructions live at `partner-built/common-room/skills/weekly-prep-brief/SKILL.md`. They point to one reference file, `references/briefing-guide.md`, which holds guidelines on three subjects: how to structure a briefing, the logic for prioritizing, and how to handle edge cases. Cancelled meetings and new accounts with no data are two of the edge cases that the guide covers.